**Extending the Managed Agents MCP server beyond its nine tools**

Turning one more Claude Managed Agents endpoint into an MCP tool takes two additions in the TypeScript server quickstart at `managed-agents/mcp-server-typescript` in the anthropics/claude-quickstarts repository: a function and a registration. The registration has to state the tool's scope, which is the declaration that the server's `ALLOWED_AGENT_IDS` check is run from. The function goes in `src/managed-agents.ts`, and the registration with its scope goes in `src/tools.ts`, the file that registers the existing nine tools.